Rounding a thinking budget to 1,000 misses the floor by 24 tokens. The Claude API rejects such an extended thinking request with status 400, as it would reject 1,023, while exactly 1,024 satisfies the minimum. Set `budget_tokens` to 1,024 or higher when this `invalid_request_error` message appears:

```text
thinking.enabled.budget_tokens: Input should be greater than or equal to 1024
```